**Q: Will binder-gauntlet predict my binder's half-life or tell me where to attach a tag?**

It helps with the tag and says little on half-life. Item B8 (format and manufacturability) of this skill, in Anthropic's anthropics/life-sciences repository, checks which terminus is solvent-exposed and ≥ 15–20 Å from the interface for tag, Fc or albumin-binder attachment. It also reports the implied expression host (Cys-free with no glycosylation points to E. coli), A280 measurability (whether Trp/Tyr is present) and gene-synthesis complexity of a codon-optimised gene (GC%, repeats, homopolymers).

On pharmacokinetics (PK), B8 notes that an unmodified protein < 30–50 kDa is renally filtered, with a half-life of order minutes to hours. Half-life comes from format (Fc, albumin binding, PEG/polypeptide fusion), not sequence. Claude is told not to report a "predicted PK" beyond this.